A bike-rental company's booking assistant still runs a Claude model two generations behind the current one in its tier. Looking for savings, the developer considers only smaller models. An upgrade deserves a check before any step-down: for a workload a generation or two behind, changing the model string can be the cheapest lever on the Claude API. In Anthropic's published runs, the cheapest upgrade was often the new model at a lower effort setting.

The saving is not guaranteed. On a coding benchmark, Claude Fable 5.2 at its default effort cost more per solved task than Claude Fable 5.1. On one research benchmark, Claude Fable 5.2 cost less per task but scored lower. The developer should therefore run the newer model on the booking workload, include lower effort settings, and read cost per completed task together with quality before switching.